Mei, who teaches an evening programming course, wants a calculator demo that refuses anyone without permission. Her token-checking class, `JWTTokenVerifier` (a `TokenVerifier` subclass), is written, but nothing uses it yet.

In the Model Context Protocol (MCP) Python SDK, authorization is switched on with two `MCPServer` arguments, `token_verifier` and `auth`:

```python
mcp = MCPServer(
    "Math",
    token_verifier=JWTTokenVerifier(),
    auth=AuthSettings.model_validate(
        {
            "issuer_url": ISSUER,
            "resource_server_url": MCP_SERVER_URL,
            "required_scopes": ["mcp:tools"],
            "validate_token_resource": True,
        }
    ),
)

@mcp.tool()
def add(a: float, b: float) -> float:
    """Add two numbers together."""
    return a + b
```

`ISSUER` is the exact `issuer` value from the authorization server's metadata, and `MCP_SERVER_URL` is the URL that clients connect to. Tools are then registered with `@mcp.tool()`. `validate_token_resource` requires SDK version 2.2; earlier versions ignore it.